**`[object Object]` in a printed path list**

Joining a filesystem list into text can print `[object Object]`, and the compiler gives no warning about it. The cause is a literal-marked entry, which `getConfig()` returns as the object it was given. Treating an entry as a plain string, by contrast, does fail to compile. Use `typeof entry === 'string' ? entry : entry.path` to get the path. Embedders of Anthropic Sandbox Runtime (srt) meet this because the four lists of `SandboxRuntimeConfig` are typed `FilesystemPathEntry[]`, defined as follows.

```ts
(string | { path: string; literal: true })[]
```